A quality assurance lead at a pharmaceutical company is asked whether AI-generated material could stand up to an audit. She needs a yardstick for her answer before a pilot starts.

The regulatory and compliance readiness dimension of the Life Sciences AI Adoption Index provides one. The index is the pre-pilot self-assessment in Anthropic's Enterprise AI Transformation Guide for Life Sciences, and this dimension has three levels:

- Building foundation (1–2): controls are reactive and manual, and AI outputs are not audit-ready.
- Growing capability (3–4): there is an established validation program, with regular audits and basic 21 CFR Part 11 compliance.
- Transformation ready (5–6): controls are proactive, audit trails are automated, and AI outputs are validated for submission.

She picks the description that matches current practice and records the score. Regular audits and basic Part 11 compliance belong to the middle level, not the top.